# Annotated helper: one-line log summaries of Claude text editor calls (Python)

A team running Claude's text editor tool wants a readable log entry for every request before executing it. The helper below takes a `tool_use` block, the content block in which Claude asks for a file operation, as a dictionary.

```python
def summarize(block):
    if block["name"] != "str_replace_based_edit_tool":
        return "not a text editor call"
    args = block["input"]
    command, path = args["command"], args["path"]
    if command == "view":
        return f"{block['id']}: look at {path}"
    if command == "str_replace":
        return f"{block['id']}: in {path}, {args['old_str']!r} -> {args['new_str']!r}"
    if command == "insert":
        return f"{block['id']}: add to {path} after line {args['insert_line']}"
    if command == "create":
        return f"{block['id']}: new file at {path}, {len(args['file_text'])} characters"
    return f"unexpected command {command!r}"
```

**The name check.** The tool is defined with `"type": "text_editor_20250728"` and `"name": "str_replace_based_edit_tool"`. Blocks from Claude are labeled with the name, so comparing against the `type` string would match nothing.

**Shared keys.** Each block has `type`, an `id` starting with `toolu_`, `name` and `input`, and each `input` has `command` and `path`. The four branches cover every valid command.

**Wording around `path`.** The messages differ because the parameter does: a file or directory for `view`, the file being modified for `str_replace` and `insert`, and the new file's location for `create`.

**The `!r` conversions.** `old_str` has to match the file exactly, including whitespace and indentation. Quoting makes leading spaces and tabs visible in the log. `new_str` is the replacement text.

**The length.** `file_text` is a single string holding the whole new file, with each line break written as `\n` in JSON, so logging its size keeps the entry on one line.